# How the privacy-legal setup interview ends, step by step

The cold-start-interview skill in Anthropic's claude-for-legal privacy-legal plugin interviews a privacy team and writes its answers into a practice profile, a configuration file that the plugin's other skills read. Once the profile is written, the skill gives Claude closing instructions.

**The capability offer.** Before closing, Claude is to ask, "Want to see what I can help with?" and, on a yes, show a tailored and specific list of what the plugin does best. A user who already named a concrete first task during the interview does not get this step.

**Step 1, the summary.** Claude is to play back what it heard and point to the playbook for data processing agreements (DPAs) as the part to check hardest, asking, "did I get your positions right?"

**Step 2, the research connector.** The user is told to connect a research tool before the first DPA review or privacy impact assessment (PIA). With no tool, every citation is flagged as unverified; with one, citations are verified against a current database. The path in Cowork is Settings → Connectors, and in Claude Code the user authorizes when a skill prompts.

**Step 3, first tasks.** Claude is to propose diffing the privacy policy against actual data collection, taking on a customer DPA in the queue, and, if the volume of data subject access requests (DSARs) is high, building a DSAR response template from the systems list.

**Step 4, gaps.** A DPA template or reference PIA that the user couldn't produce gets noted. For a missing standard DPA, the warning is that the team will negotiate from scratch the first time a customer asks, and Claude is to offer a draft.

**Steps 5 and 6.** Two closing notes say that any answer can be changed later and that the profile improves with use.